People adopt a new experience faster when the examples resemble their own jobs, so Claude Enterprise admins replace the sample starter prompts with ones built on the organization's connectors and files. Other preparation includes appointing one feedback collector per team, handing the helpdesk its cheat sheet, and announcing the start date and where questions go, with links to What's changing for you, the Quick-start and the FAQ. These steps come ahead of the pilot and ahead of the org-wide rollout of unified Claude, which combines chat and Cowork.